**If idle cleanup removes a volume and the user returns, what does the agent see? Self-hosted Claude Managed Agents, Kubernetes charts.**

The session's next sandbox starts with none of its earlier files in `/workspace`. It has new clones of the session's repositories and nothing else from before.

That cleanup happens only if you set `dispatcher.retentionDays` in `cma-values.yaml`, which lets the dispatcher delete a volume once the sandbox has been stopped for that many days. The chart's default of `0` leaves it off, whereas the Amazon EKS example values file deletes a session's files after 7 idle days. To avoid surprising a returning user, choose more days than a session's longest wait for a message plus your longest outage. Days already stopped count when you first apply the value.